The busiest Claude Code user at a 3D printing marketplace has vanished from the weekly leaderboard. Nothing changed in the reporting code; she simply began signing in with a Claude Max plan instead of the company's Claude Console organization.

The leaderboard reads from the Claude Code Analytics API, and that API does not include usage from Claude subscription plans. A sign-in with Pro, Max, Team or Enterprise attributes the activity to the person's claude.ai organization, so no request to `/v1/organizations/usage_report/claude_code` will return it. Records there cover only usage authenticated against the Console organization.

To see her work again, the team can turn to OpenTelemetry export, which works on any plan. The alternatives don't cover Max: the Analytics dashboard in claude.ai is for Team and Enterprise plans, and the Claude Enterprise Analytics API is for Claude Enterprise organizations.